**Questions and answers on adopting SEP-414 in an MCP implementation**

SEP-414 is a Model Context Protocol (MCP) proposal, created 2025-04-25 and Final, about carrying OpenTelemetry trace context in the `_meta` field of MCP messages.

**Is SEP-414 a breaking change?**
No. The proposal is backward compatible, because it documents conventions that already existed. What it adds to the MCP specification is documentation: a statement of the keys and their value formats, a non-normative example, and a note explaining why the keys are an exception to DNS prefixing in `_meta`.

**Does trace context raise a security consideration?**
SEP-414 names one. The trace context placed in `_meta` may include correlation IDs, and implementations should handle it according to existing data-handling guidance appropriate to their environment.

**Which proposal deals with passing `_meta` values on as HTTP headers?**
That is SEP-2028. It builds on SEP-414 for forwarding `_meta` values to HTTP headers, and SEP-414 describes itself as a foundation for related proposals of this kind.

**Where do reserved `_meta` keys come in?**
Reserved keys in `_meta` are the topic of SEP-1788. According to SEP-414, SEP-1788 should be updated with `traceparent`, `tracestate` and `baggage` when SEP-414 is implemented.

**Should the trace keys get a DNS-style prefix like other `_meta` keys?**
They should not. SEP-414 exempts `traceparent`, `tracestate` and `baggage` from the prefixing convention so that they stay compatible with existing implementations and the OpenTelemetry semantic conventions.